Dmitri, a backend developer, funds his prototypes with the monthly API credits he claimed on his Claude Max plan. His startup is deciding between a Team and an Enterprise plan, and he wants to know what happens to that allowance once his personal account moves in.

For monthly API credits claimed on a Max or Ultra plan, new credits stop in both cases. Moving to a Team organization ends the link between his Max plan and his Console organization. A Team Owner or Primary Owner can then claim the team's credits, once the Team plan has been active for seven days. Moving to an Enterprise organization leaves the credits he already holds usable until they expire, but Enterprise plans aren't eligible for monthly API credits. If the startup picks Team, Dmitri will ask its Owner to make the claim after those seven days.